Customers of a personal finance chatbot often begin with a savings question and then drift to exchange rates. Its developer, Tomás, restarts the chat with a different set of functions whenever the topic changes.

Dynamic tool loading removes the need for that restart. As described in the Claude Cookbook recipe "Tool search with embeddings" (November 24, 2025), the application returns tool definitions inside tool results using Claude's tool search feature, so Claude can discover new tools mid-conversation and use them immediately. When Claude calls `tool_search`, the tool that finds other tools, Tomás's code answers with a `tool_result` whose content is a set of `tool_reference` blocks for the matching tools.

```python
{
    "type": "tool_result",
    "tool_use_id": tool_use_id,
    "content": tool_references,
}
```

The recipe uses the Anthropic Python SDK with `claude-sonnet-5-5`, and each `messages.create` call includes the beta header that enables tool definitions in tool results:

```python
extra_headers={"anthropic-beta": "advanced-tool-use-2025-11-20"}
```